A key that Claude Desktop has stopped reading on third-party (3P) deployments does nothing, whatever value an administrator assigns to it, and the right action is to delete it from the configuration. Keys in that state carry the label "Deprecated". A different label covers keys whose underlying feature is still in beta: those are marked "Beta".